**We switched on the Compliance API this morning. I expected the Activity Feed to backfill last month's Claude Files API activity, including list calls, but I see none of it. Will it arrive later?**

It won't, for two separate reasons. The Activity Feed doesn't record operations that happen while the Compliance API is off, and those records can't be recovered afterward. Last month's uploads, downloads and deletions therefore won't show up. The Compliance API has to be on before you rely on the feed as an audit trail.

List calls are missing for another reason: the feed never records listing files or retrieving file metadata, even with the Compliance API on. The Files API operations it covers are uploads, content downloads and deletions from the Claude Console, a CLI sign-in or a Developer API key.